**How do I detect thinking blocks dropped for coming from another account?**

*Claude Fable 5.2. No error, yet I suspect blocks are being discarded. Any signal?*

There is one, behind a beta header. Send `thinking-binding-controls-2026-08-01`, and the response reports every discarded block in its `input_transformations` field. A block removed because it came from an account other than the producing one or one linked to it is listed with:

```
reason: "organization_binding_mismatch"
```

This reporting covers thinking blocks from both Claude Fable 5.2 and Claude Mythos 5.2, and it's offered on the Claude API and on Claude Models on Google Cloud (Google managed). The request itself succeeds when such a block is dropped, which is why you see no error and need to inspect that field.